**Translating a C# memory tool into Go**

Most of the memory-handling names carry over when code for Claude Managed Agents memory stores (beta) moves from the C# SDK to the Go SDK. The capitalized fields `Path` and `Content` stay, and so does the method that edits an existing memory, `client.Beta.MemoryStores.Memories.Update()`. Two calls need renaming. Adding a memory changes from `client.Beta.MemoryStores.Memories.Create()` to `client.Beta.MemoryStores.Memories.New()`, and fetching one changes from `.Retrieve()` to `.Get()`.